A service incident is a disruption in which Claude is unavailable or significantly degraded for all or most users. Service incidents represent actual technical problems with Anthropic's systems. That sets them apart from capacity constraints, where the system is functioning normally while it manages high demand across all users.